An updated logo is ready for a museum's audio-guide app, and marketing wants it on the screen where visitors approve logging in with Claude. The developer asks what has to be in place before Anthropic can look at the change.

A new name, logo, or homepage sends a live Sign in with Claude OAuth app back to review. To send a change for review, the app's homepage must be on a proven domain, meaning one whose control you've shown by adding the TXT record from the Claude Console to its DNS. The new logo falls under that requirement.

There is one exception: a change that only removes the homepage or the logo doesn't need a proven domain. Removing the homepage's hostname has its own cost, because only test users can then sign in. Sign in with Claude is a beta feature and can change.